# Briefing: the six practices behind MCP tool use in Claude Code plugins

**Subject.** The file `tool-usage.md` belongs to the mcp-integration skill of the plugin-dev toolkit in Anthropic's `anthropics/claude-plugins-official` repository. It covers the use of Model Context Protocol (MCP) tools in plugin commands and agents.

**What the guide requires.** Its conclusion names six practices for using MCP tools effectively. Developers learn tool schemas via `/mcp`, pre-allow tools in commands appropriately, and handle errors gracefully. They also optimize performance through batching and caching, provide good UX through feedback and clear errors, and test thoroughly ahead of deployment.

**A pattern to apply them to.** "Search and Process" is a four-step command structure. In the Search step, the command calls a search tool with filters; the guide's example name is `mcp__plugin_api_server__search`. Filter adds local filtering if it is needed, Transform processes each result, and Present formats the output and displays it to the user.

**If the tool is unavailable.** The `/mcp` command has a second use here, since it shows whether the server is connected. The other checks are correct MCP server configuration and an exact match of tool names, where letter case matters. Claude Code should be restarted once the configuration has been changed.

**If performance suffers.** The performance checklist extends the batching-and-caching practice to four items: batch queries in place of individual calls, cache results when appropriate, avoid tool calls that are unnecessary, and make calls in parallel when possible. The guide's example of good batching is one filtered search:

```markdown
Steps:
1. Call mcp__plugin_api_server__search with filters:
   - project_id: "123"
   - status: "active"
   - limit: 100
2. Process all results
```